An engineer writing an architecture note for a contract-drafting tool has a table with one row per API call. For the call that keeps processing in the US, she has to fill in the exact endpoint and its data handling status.

The call uses Claude Platform data residency, and the applicable endpoint is `/v1/messages` with `inference_geo`, the parameter that selects where model inference runs (`"us"` or `"global"`). Two eligibility statements attach to it. For HIPAA, the status is eligible. For zero data retention, the status is also eligible, with the condition that restrictions apply to Covered Models.

Her row should therefore name the Messages API endpoint together with the parameter and carry the Covered Models condition beside zero data retention only. It should also name a model that supports `inference_geo`, such as Claude Opus 4.8, since older models return a 400 error when the parameter is included.